After an update, Tomasz, a freelance game developer, finds that his coding assistant runs a newer model than the one he chose, and that the effort he had set is back to medium. Claude Code 2.1.354 explains both. It moved Opus 5.5 and Sonnet 5.5 picks saved to a user's account over to 5.6; on Enterprise, the move happens once an admin allows it. Model IDs written in settings stayed as they were. To return to Opus 5.5, Tomasz can run:

```
/model claude-opus-5-5
```

If he keeps the new model, he has two things to redo. Effort starts at medium on Opus 5.6 and Sonnet 5.6, and an effort level or auto-compact window saved for Opus 5.5 or Sonnet 5.5 doesn't carry over. He sets the level again with `/effort` and the window with `/autocompact`.